A growth marketer at a meal-kit company spends her mornings talking through campaign ideas with Claude, then leaves the conversation to look up the numbers in her analytics account. She would like to ask about those numbers in the same place where she does her thinking.

If her company keeps its product data in Mixpanel, the Mixpanel connector is the piece she is missing. It appears in the Claude marketplace on claude.com under the description "Analyze, query, and manage your Mixpanel data." The connector lets her query and analyze Mixpanel data directly in Claude, so the question and the data meet in one conversation. It also covers managing that data, not only reading it. To set it up, she opens the Mixpanel listing in the marketplace and selects "Add to Claude," which opens in a new tab.